CodePath is a nonprofit reprogramming computer science education to create the first AI-native generation of builders. It partnered with Anthropic, the maker of Claude, to create the Claude Academy course AI Fluency for Builders. The course draws on research with engineers and product builders about their actual needs, concerns and aspirations for adopting AI.